**First generated token versus first visible token**

Nothing readable reaches the client at the moment of a model call's first token if the call thinks before it writes, because that token is a thinking token. Time to the first generated token, stored as `call_first_token_secs` in `sweep.jsonl` and `baseline.jsonl`, then differs from the time at which something can be read. Adding the first call's thinking at that call's own output rate gives an estimate of a task's first visible token, and this is the method of the Claude Cookbooks latency optimization notebook.